A developer at a recruiting-software company builds a web form where clients paste their encryption key details. A shell script takes whatever arrives and passes it to the `ant` CLI to register the key through the Claude Platform Admin API.

Passing the input straight through is dangerous. The `ant` CLI reads a value such as `@.env` as a file name and sends that file's contents, so a client's entry could cause a local file to be sent. When registering a customer's key for Enterprise Frontier Safeguards (EFS) with the Admin API, the developer should accept only these characters in the values the customer sends back: letters, digits, `:`, `/`, `.`, `-` and `_`. An `@` is not on that list, so a check placed before the CLI call rejects `@.env`.